**FastMCP in the mcp-builder Python guide**

Anthropic's anthropics/skills repository on GitHub holds skills, which are folders of instructions, scripts and resources that Claude loads dynamically for specialized tasks. One of them, mcp-builder, includes a reference file at skills/mcp-builder/reference/python_mcp_server.md titled "Python MCP Server Implementation Guide". It collects Python-specific best practices and examples for implementing MCP (Model Context Protocol) servers with the MCP Python SDK. Its topics are server setup, tool registration patterns, input validation with Pydantic, error handling and complete working examples.

The guide builds on FastMCP, a high-level framework for building MCP servers that the official MCP Python SDK provides. FastMCP contributes three things. It generates a tool's description and inputSchema automatically from function signatures and docstrings. It integrates Pydantic models for input validation. And it registers tools through a decorator, `@mcp.tool`.

A quick reference near the top of the guide lists the key imports:

```python
from mcp.server.fastmcp import FastMCP
from pydantic import BaseModel, Field, field_validator, ConfigDict
from typing import Optional, List, Dict, Any
from enum import Enum
import httpx
```

With those in place, a server is created by passing its name to the `FastMCP` constructor. Each tool is an async function that takes a Pydantic model as input, and the decorator above it supplies the tool's name and annotations:

```python
mcp = FastMCP("service_mcp")

@mcp.tool(name="tool_name", annotations={...})
async def tool_function(params: InputModel) -> str:
    # Implementation
    pass
```

In this pattern `InputModel` stands for the Pydantic input model, and the function is declared to return a string.